A penetration tester accepts that AI can spot a bug in a browser. What he wants is a close technical look at the next step, in which the AI turns a bug into working attack code.

Anthropic examined one such case in an article dated March 6, 2026, titled "Reverse engineering Claude's CVE-2026-2796 exploit." CVE-2026-2796 is the identifier of one of the vulnerabilities that Claude found in Firefox. The article dives deep into how Claude wrote an exploit for it. In this case Claude did both jobs: it discovered the Firefox vulnerability, and it wrote the exploit. CVE-2026-2796 was one of several vulnerabilities Claude found in that browser, and it is the one this article concentrates on.